A Claude Enterprise group made through the Admin API starts empty: nobody belongs to it and no roles are attached. What you provide is its name, which must be at least 1 character and at most 255. To set up a group called "Support", authenticate with an Enterprise Admin API key holding `write:rbac_groups` and send `POST /v1/organizations/rbac_groups`. The equivalent with the Python SDK is:

```python
client = anthropic.Anthropic()

group = client.beta.organization.rbac_groups.create(name="Support")
print(group.id)
```